With Claude Tag read-only mode on, new Slack workspaces can still join Claude Tag in two ways. An organization owner can make a new connection to a workspace or an Enterprise Grid, and the first use of Claude in a Grid workspace sets that workspace up automatically. The mode refuses a third way, which is adding a workspace of a connected Grid by hand. The Claude Tag API is in beta and available to Claude Enterprise organizations only.